**What does Claude Opus 4.7 cost, and is there a cheaper way to run a big pile of requests?**

Base pricing for Claude Opus 4.7 is $5 per million input tokens and $25 per million output tokens, often written as $5 / $25 per MTok, where MTok means one million tokens. For a large pile of requests, use the Batch API: its requests are discounted 50% on both input and output. On Claude Opus 4.7 that works out to $2.50 per million input tokens and $12.50 per million output tokens. As an example, 2 million input tokens plus 1 million output tokens cost $35 at base prices and $17.50 through the Batch API.